**Handling blocked Claude Fable 5 requests in an API application**

An application built on Claude Fable 5 (`claude-fable-5`) needs somewhere to send requests that the model's safety checks block, and the model to configure for this is Opus 4.8 (`claude-opus-4-8`). The retry can live in the application's own code, written with the Anthropic SDK helpers, which is called client-side fallback. On the native Claude API and on Claude Platform on AWS, the API can perform the retry itself. That built-in option is server-side fallback, a feature behind a beta header and the recommended choice of the two.